**Q: Some sites open links in a new tab. What does the click's result look like so Claude knows that happened?**

Return the click's normal acknowledgment together with a `browser_state` block. In the Claude API's browser use tool (`browser_toolset_20260801`), that block lists all open tabs and names the new one in a `tab_opened` entry under `state_changes`:

```json
{
  "type": "tool_result",
  "tool_use_id": "toolu_01EgTXj1FjE2FCTt2zNFWLao",
  "toolset_name": "browser",
  "content": [
    { "type": "text", "text": "Clicked element ref_5." },
    {
      "type": "browser_state",
      "tabs": [
        { "tab_id": "tab-1", "title": "Documentation", "url": "https://example.com/docs", "active": true },
        { "tab_id": "tab-2", "title": "Pricing", "url": "https://example.com/pricing" }
      ],
      "state_changes": [{ "type": "tab_opened", "tab_id": "tab-2" }]
    }
  ]
}
```

Set `"active": true` on whichever tab your executor left active, which here is still `tab-1`. The API then appends a Tab Context footer listing both tabs. If you omit the report, Claude would have to call `list_tabs` to discover a tab it never asked for.